**Casting Claude as a legal expert who summarizes notes**

For the merge step of a chunked legal summary, the input is a set of notes about a document and no longer the document itself. Anthropic's Python SDK example sets the role accordingly: "You are a legal expert that summarizes notes on one document." The notes and merge instructions, stored in `final_summary_prompt`, travel as the only user message, and the first text block of the reply is the result. The role sentence goes in the `system` parameter of `client.messages.create`:

```python
response = client.messages.create(
    model=model,
    max_tokens=max_tokens,
    system="You are a legal expert that summarizes notes on one document.",
    messages=[{"role": "user", "content": final_summary_prompt}],
)
return next(block.text for block in response.content if block.type == "text")
```